**Claude says it can't find a file I'm sure is there**

A document may be invisible to Claude because your own account can't open it, because it's saved only on your computer, or because it was uploaded recently and isn't searchable yet. Try opening it yourself in Microsoft 365 and confirm that it lives in OneDrive or SharePoint. Then retry with the exact file name or distinctive keywords, adding the SharePoint site or library name if you use a work or school account. If SharePoint's own search finds a file that Claude misses, raise it with your Microsoft 365 admin. These steps apply to the Microsoft 365 connector.